Roughly 24 accounts appeared on a consolidated list that Claude returned in about 26 minutes, gathering the requests made in Slack for a feature nearing launch. Every requester got a single line showing a Slack handle, a team, the account, and a link back to the original ask. The purpose was to notify the sales reps who had requested the feature for their customers. Anthropic's August 2026 article attributes the job to Steph Soderborg of product strategy and operations, working with Claude Tag.